**`omit` seems to do nothing in Python `anthropic` 2.0.0**

*I pass `extra_headers={"X-Api-Key": omit}` and my key still shows up in the request. Is `omit` broken?*

`omit` is aimed at the wrong header. Version 2.0.0 of the Python SDK uses Claude API version `2026-10-21` and sends the key in `Authorization`, so omitting `X-Api-Key` no longer keeps the key off. Target the new header:

```python
extra_headers={"Authorization": omit}
```

Sending a different key on a single call changed in the same way. With `extra_headers={"X-Api-Key": other_key}`, both keys now go out. Write this instead:

```python
extra_headers={"Authorization": f"Bearer {other_key}"}
```

One caution: if your old omission existed so that only an authentication token was sent, delete it, because omitting `Authorization` would remove the token.